**Q: Row says `3 PRs` instead of a number. How do I see which ones?**

Select the row and press `Space`. That opens the peek panel, a quick look at the session from inside agent view, and it lists every pull request linked to that session.

Agent view, Claude Code's research-preview screen for background sessions (`claude agents`), normally labels a row with its linked pull request, such as `#1234`. Once a session is linked to more than one pull request, the label switches to a count like `3 PRs`. The count's color comes from the open pull request that most needs attention, so it reflects one of the group and you need the panel for the full list.